Agency-sounding copy is the very result a small-business owner wants to avoid when web pages go out under their name. To prevent it, Claude is told to read the shared voice profile first, before producing any text that speaks as the owner. This instruction and its reasoning appear near the top of content_rewrite.md, the page-writing reference of the seo-ai-visibility skill in Anthropic's small-business plugin.